**Quick one: commands for looking at and cleaning up the MCP servers I've set up in Claude Code?**

Three run in your shell, and one runs inside a Claude Code session:

```bash
# Every configured server
claude mcp list

# One server's details
claude mcp get notion

# Delete a server
claude mcp remove notion

# At the Claude Code prompt: server status
/mcp
```

Replace `notion` with the name of your own MCP (Model Context Protocol) server. Use `claude mcp list` for the overview, `claude mcp get` to inspect a single server, and `/mcp` when you're already in a session and want to check status there. Removing a remote server also deletes its stored OAuth tokens and client registration, though it doesn't revoke the tokens with their issuer.